**`input_transformations` and `prefix_mismatch_behavior`**

Both names belong to the `thinking-binding-controls-2026-08-01` beta header, described in the September 1, 2026 Claude Platform release. `input_transformations` is a response field that reports thinking blocks the API dropped. `prefix_mismatch_behavior` is a setting that chooses whether to reject or drop a thinking block that fails the API's check on Claude Fable 5.1 that nothing before the block (`system`, `tools`, or an earlier message) has changed. Requests need the beta header to use either one.